If Claude has to write out a model string for an LLM-powered app, tell it which model to default to and spell the identifier exactly. The ID for Claude Opus 5.6 is `claude-opus-5-6`, so the prompt can say: "When an LLM is needed, please default to Claude Opus 5.6 unless the user requests otherwise. The exact model string for Claude Opus 5.6 is claude-opus-5-6." Pairing the name with the model ID this way sets a default while leaving users free to ask for something else.